# Lecture notes: schemas as interfaces in Claude API tool use

**1. From prose to calls.** A model asked about a train delay can only write about it. With tool use, the application declares a set of operations and fixes the shape of their inputs and outputs. Claude answers with a structured request for one of those operations and executes nothing itself. The application's code, or Anthropic's servers, does the work. Under this contract Claude behaves less like a text generator and more like a function that the application calls.

**2. Familiar engineering.** Students who have integrated classical APIs already know the three moves:

1. Define the schema.
2. Handle the callback.
3. Return a result.

One thing differs from an ordinary typed interface. The party choosing which function to call, and at what moment, is a language model reading the conversation.

**3. Why the exact signature can matter.** Because the caller is a trained model, two schemas for the same operation are not always equal. Anthropic publishes schemas for `memory`, `bash`, `text_editor`, `computer` and `browser`, and these are trained-in: Claude has been optimized on thousands of successful trajectories using those precise signatures. A homemade shell tool may do the same work as `bash`, yet it forfeits that benefit. The published schema is the interface Claude already expects, so Claude calls it more reliably and recovers from errors more gracefully.

**Discussion question.** A rail app needs delay lookups and file edits. Which schema should the team write?

*Answer:* the delay lookup, since it is specific to the app. File edits should use `text_editor`, which the application still executes.